**Q: Which Claude feature did Respiro's founder think people overlook?**

Vision. In Anthropic's May 1, 2026 profile, Kostiantyn Vlasenko, who built the stress management app Respiro with Claude Code after deciding to enter the Built With Opus 4.6 Claude Code Hackathon, called Claude's vision capabilities its most under-appreciated feature. His method was to send Claude a screenshot to analyze, have it say what it saw, and then use that to be guided through complex interfaces. His example involved Meta: "I had to create an API token on Meta and I was just getting lost in their interface, but Claude really understands and guides you everywhere you need to go."